`workspace_ids`, a read-only List of String on items of the `anthropic_federation_rules` data source in the Anthropic Terraform provider, holds the tagged IDs of the workspaces a federation rule is enabled for. Two caveats apply. The list may be empty for older rules that carry only the legacy `workspace_id` binding. It is also ignored at exchange time whenever the rule's `applies_to_all_workspaces` flag is true.